**How can I see what my whole organization is doing with Claude?**

*I just took over managing our company's Claude Team plan. I can find my own usage, but I need a view across everyone, and I'd like to get Cowork activity out of the app.*

Two separate tools cover this. To export Claude Cowork activity, people who manage an organization use monitoring. To see usage across the organization's members, use the usage analytics available on Team and Enterprise plans, which the support article "View usage analytics" describes. The **Settings > Usage** page at claude.ai/settings/usage is where you check your own usage, so for a view across your members, go to usage analytics instead.